An agent triaging an incident in the "Ship Your First Managed Agent" workshop may not know every metric name available for the fictional e-commerce stack. Requesting a name that doesn't exist reveals them, because the workshop's `get_metrics` tool responds by listing the metric names that do exist. This tip appears in the `incident-triage-runbook` skill, the SRE team's runbook for latency and error-rate incidents in Anthropic's anthropics/cwc-workshops repository on GitHub.